An HTML, SVG or React file that appears as code in a Cowork task may reflect a change that Claude Desktop made on 2026-12-01. In v18.19841.1, some files of these three types, in tasks on the user's own computer, began displaying as code at first. They stayed that way until the user selected Show preview.